**I'm pretty new to this and want to try the pyright-lsp plugin with Claude Code. How do I get Pyright itself onto my machine, and does it have to be through npm?**

You can use npm, but two Python-side installers work as well. The README for pyright-lsp, Anthropic's plugin that supplies the Pyright Python language server to Claude Code, offers three routes. The first installs Pyright globally via npm:

```bash
npm install -g pyright
```

The second uses pip:

```bash
pip install pyright
```

The third uses pipx, and the README labels it "recommended for CLI tools" (CLI meaning command-line interface):

```bash
pipx install pyright
```

These commands are alternatives, so you need only one of them. The package is called `pyright` in all three.